`event.timestamp` is the primary sort key for putting a Claude Code session's OpenTelemetry events in order, and `event.sequence` orders events that share a timestamp. The sequence counter cannot do the job alone because it is counted per process. A session resumed without forking keeps its `session.id` but draws `event.sequence` values from the process that resumed it, so a later event can have a lower value than an earlier one or repeat one.